A Go worker at a car-dealership lead-response company archives a workspace and sends the removal request for the dealer's record immediately afterward. The request is refused, and the worker marks the job as broken.

Claude Platform's API refuses to delete an Enterprise Frontier Safeguards (EFS) customer's user profile in two situations. The first is while any workspace linked to the profile is still unarchived, so a dealer with several linked workspaces needs all of them archived, each by the steps for an attached user profile. The second is when a bucket was attached. Archiving detaches the bucket, and the API refuses the delete until 3 hours have passed.

The worker should archive every linked workspace, wait 3 hours if a bucket was attached, and then send the delete request. Since archiving can't be undone, needed files and message batch results are downloaded beforehand.